**Q: Claude Code: admin-deployed settings vs. a developer's own settings. Which wins?**

Managed settings take precedence. Claude Code settings form a hierarchy, and the managed ones are those an administrator delivers, for example through server-managed settings, `managed-settings.json`, an MDM profile or the registry.

The MCP server lists need extra care. An `allowedMcpServers` allowlist in managed settings is only a soft allowlist by itself, because users can broaden it in their own settings. Set `allowManagedMcpServersOnly` to `true` in managed settings to make the managed allowlist the only one that applies. That key has no effect in other scopes. Even with it on, users can still block servers by adding `deniedMcpServers` entries to their user settings.